Some Claude Managed Agents jobs end in one thing that can be checked: a PR, a report, an artifact. For these, the harness can grade every iteration against a rubric of criteria that you write, with the agent revising until the work passes. You get this loop by starting the session with a `user.define_outcome` event instead of a `user.message` event. TypeScript clients send it through the beta method `client.beta.sessions.events.send`.